**Sequence of a Containment Response in the `ncr-writeup` Skill**

The `ncr-writeup` skill, from Anthropic's Claude for Manufacturing plugin, follows a set order when writing a nonconformance report (NCR).

**First: scope.** The skill determines how many parts are suspect. Containment cannot come earlier, because the scope sets how many parts it has to go and find.

**Next: containment, location by location.** Five locations are ranked by urgency, roughly the reverse of how easy they are to reach.

*Usually immediate*

1. `installed_at_customer`: The plant's records do not show these parts. The typical action is to ask the customer whether any have been installed or shipped on.
2. `at_customer`: Delivered shipment records in the ERP, the enterprise resource planning system, supply the quantity. The customer is typically notified and asked to quarantine the receipt.
3. `in_transit`: The ERP's shipment records not yet delivered supply the quantity, and the typical action is to intercept at the carrier.
4. `wip_at_machine`: `inventory` rows at the cell or machine, together with `production_output`, locate this work in process. Typically the next operation is stopped and the parts are held at the cell.

*Usually same day*

5. `finished_goods`: `inventory` rows at a warehouse or cage location show these parts. They are typically moved to quarantine and tagged with the NCR reference.

**In every NCR: all five present.** Each NCR addresses every one of these locations, including any with a zero quantity. An omitted location would be read as "no parts there" when the real meaning might be "nobody has checked."